**Q: Our IT lead has a custom role on our Claude Enterprise plan and can open Plugins & skills, but there's no Add menu and she can't approve publish requests. Is the page broken?**

The page is working as designed. Her role most likely has the Libraries admin permission set to "Can view." In Organization settings, both the Plugins & skills page and the Connectors page require Libraries, at either View or Manage. With View, Plugins & skills is read-only: the Add menu and availability settings are absent, and she can't approve or deny publish requests. To give her those controls, open Organization settings > Roles, edit her role, and set Libraries to "Can manage" on the Permissions tab. Admin permissions like this apply only to members whose role is set to "Custom."